During testing of an interactive fiction game built in C#, a scene request to `claude-fable-5-2` is declined and the story halts. The developer had assumed that the Claude API would try another model by itself, so the game has no code for this case.

Handing a declined request to another model is called a refusal fallback, and on the Claude API it is opt-in. A request sent without fallbacks simply stops when it is refused, with `StopReason` equal to `"refusal"`.

To opt in from the Anthropic C# SDK, the developer uses `client.Beta.Messages` and sets `Fallbacks = new Default()` together with `Betas = ["server-side-fallback-2026-07-01"]`. This beta, server-side option is documented only for the Claude API and Claude Models on Google Cloud (Anthropic managed). A refusal can still stand in categories without a recommended fallback model, so the game should keep checking `StopReason`.